A small team making a library-catalog tool wants an agent to tidy new records every night without anyone starting it. They have not settled on a model or a platform, and they want to know where this works and how mature it is.

Scheduled deployments, part of Claude Managed Agents, let an agent start sessions autonomously on a cron schedule. They are available on the Claude API, Claude Platform on AWS, and Claude Models on Google Cloud (Anthropic managed). The status is beta on every model, so picking Claude Opus 5.6 over Claude Haiku 5.5 does not change it. The required beta header value is:

```
managed-agents-2026-04-01
```

Beta headers give access to experimental features before they become part of the standard API. In the Python SDK, deployment calls sit under `client.beta.deployments`, for example `client.beta.deployments.run(deployment.id)`.